**Q: When porting a library, do error message strings count toward parity? What did the toml migration decide?**

They counted. In the run1-toml difference report from Anthropic's code-migration-kit-with-claude-code, row 13 compared the `dump()` guard in two TypeScript ports of toml 0.10.2.

Translation A (rulebook) kept the truthiness check `if (!f.write)` and Python's exact message, "You can only dump an object to a file descriptor". Translation B (scratch baseline) used `typeof sink?.write !== 'function'` and rewrote the message as "dump() requires a sink with a write() method".

The verdict went narrowly to "rulebook right". The report reasoned that messages are part of the observable parity surface, and that B's stricter guard rejects a truthy non-callable `write` that Python accepts. It also asked, as Amendment 8, to codify the exception mapping that A had improvised.